Allow "Always allow" for connector tools is an organization setting in Claude that is off by default. In Cowork, members of Team and Enterprise organizations can choose Always allow for the Microsoft 365 connector's write tools, which send, create, or update content, only while this setting is on. For the 11 limited Outlook, Calendar, and Teams tools, there is a second requirement: the admin must also have set that individual tool to Always allow.